**The advisor in Claude Managed Agents**

An advisor is a model that a session's primary thread can consult in the middle of a turn for strategic guidance. Typical occasions are planning an approach, getting past an obstacle, and reviewing work before finishing. Managed Agents is in beta (header `managed-agents-2026-04-01`), and advisor models are not available on Amazon Bedrock.

The `advisor` setting lives in the agent's `multiagent` block and is off until you enable it. Its enabled form has exactly two fields, `type` and `model`. This Python SDK call, where `client` is the API client, pairs a `claude-sonnet-5` agent with a `claude-opus-5-6` advisor:

```python
agent = client.beta.agents.create(
    name="Backend engineer",
    model="claude-sonnet-5",
    system="You implement backend features end to end. Consult the advisor before major backend design decisions.",
    multiagent={
        "type": "multiagent_20261001",
        "advisor": {"type": "enabled", "model": "claude-opus-5-6"},
    },
)
print(agent.id)
```

Two neighboring settings go unmentioned in this call, and both default to enabled. `subagents` lets the agent delegate tasks, including to inline agents (agents defined on the spot rather than created beforehand), and `workflows` lets it start background runs of many agents. An agent meant to take advice yet do all the work itself needs both set to `{"type": "disabled"}`.

The choice of advisor model is constrained. It has to meet a minimum capability level, and the agent's own model can't be more capable than it, though equals may pair. The advisor tool's model compatibility table defines the valid combinations.

The platform checks the pairing at three moments. Saving the agent with an invalid pairing returns a 400 validation error, and so does creating a session. The third check happens as each consultation starts: if the pairing is no longer valid then, only that consultation fails, and the session carries on.